**Grepping my logs for the UUID in a `File not found` error finds nothing. How do I trace it?**

*This is the Compliance API response:*

```text
File not found: 0d3b8f72-6c1e-4a59-b2de-7f4c9a1e5b60
```

For a `claude_file_...` ID, the file endpoints and the generated-file endpoints both return this 404 body, and it names the file by its underlying UUID instead of the ID in your request. Trace the failure from the ID you sent.

What you do next depends on where that ID came from. If you took it from a message's `generated_files` array, look up the chat it came from with Get chat messages. Otherwise, reconcile it against recent `claude_file_uploaded` or `claude_file_deleted` activities in the Activity Feed, and check for the chat's `claude_chat_deleted` activity too.